**`chat(messages, system=None)`: a reusable helper for Claude on Amazon Bedrock**

This Python `chat` function wraps the `converse` call and makes the system prompt (Claude's role text) optional. It builds the request parameters, adds `system` only when a value is given, and returns the text of the reply.

```python
def chat(messages, system=None):
    params = {"modelId": model_id, "messages": messages}
    
    if system:
        params["system"] = [{"text": system}]
    
    response = client.converse(**params)
    
    return response["output"]["message"]["content"][0]["text"]
```

With no system prompt, Claude responds as its default self. With one, it adopts that specific role.